**Automatic resuming: what it covers and what it skips**

Automatic resuming is the Claude SDK's way of continuing turns that pause under Resumable Messages (beta). While it is in use, both the tool runner and the thread helper resume a turn for you. Three cases fall outside it:

- token counting
- the Message Batches API
- requests where you set `thread` (`Thread` in C# and Go) without the thread helper